Following the usual Go habit of returning on the first error, a developer of an invoice-reconciliation worker bails out as soon as the session reports a problem. The job is marked failed, and whatever the agent emits afterwards is never read.

A session error in Claude Managed Agents is one event among others on the stream, and work can stay open after it. The Anthropic Go SDK delivers it as `anthropic.BetaManagedAgentsSessionErrorEvent`, with readable text in `event.Error.Message`. Log it and carry on:

```go
// current is the event from stream.Current()
switch event := current.AsAny().(type) {
case anthropic.BetaManagedAgentsSessionErrorEvent:
    fmt.Printf("\n[Error: %s]\n", event.Error.Message)
    // no return and no break out of the loop
}
```

The worker should exit on a terminated event, or on an idle event whose stop reason is not `requires_action`. Failures of the stream itself are checked separately, with `stream.Err()` after the loop.